**Why an Office 365 or Claude SSO rule misses Claude for Intune**

An admin whose Microsoft Entra Conditional Access rule lists only Office 365 or Claude SSO has not covered Claude for Intune, the managed version of Claude for iOS. Requiring app protection at sign-in to this app takes a broader target, plus Microsoft Authenticator on the iPhone or iPad. The working configuration sets Grant to Require app protection policy and points the rule at "All resources".